Public and confidential clients split at Step 3 when Sign in with Claude (beta) is completed on the device that started it. A public client runs Steps 3 to 5 in the app: exchanging the code, validating the ID token, and creating or linking the account. A confidential client runs them on its back end, sending it the code, code verifier, `nonce`, and redirect URI. The back end then returns your session in the response body, not as a cookie.